**Q: We serve `bootstrap.relaunchEnforcementHours` to our 3P Claude Desktop fleet, and updated machines seem to ignore it. What changed?**

The key moved. In a breaking change for third-party (3P) deployments, Claude Desktop v1.46388.1 (2026-09-04) changed its path in served configuration:

```
old: bootstrap.relaunchEnforcementHours
new: lifecycle.relaunchEnforcementHours
```

This key sets the window before a restart prompt becomes a required restart. Version v1.46388.1 no longer reads the old path, so move the value under `lifecycle`. Earlier versions do not read the new path, which matters if some devices haven't updated yet. The key name in the flat format and in device management is unchanged: it is still `relaunchEnforcementHours`.